Creating a Message Batch in the Claude Java SDK involves nested builders: an outer one for the batch of Messages API requests, and an inner `Request.Params` builder with each request's settings, such as `.model()` and `.maxTokens()`. A beta name is declared at the outer level rather than among those per-request settings. The method is `.addBeta(...)` on `BatchCreateParams.builder()`, using the class from `com.anthropic.models.beta.messages.batches`.

```java
// betaName: the beta to enable; request: a BatchCreateParams.Request
client.beta().messages().batches().create(BatchCreateParams.builder()
    .addBeta(betaName)
    .addRequest(request)
    .build());
```